Three use cases fit the memory tool, the Claude API feature that lets Claude 4 and later models save files across conversations. The first is maintaining project context over multiple agent sessions. The second is applying lessons from past interactions, decisions and feedback to new tasks. The third is building up a knowledge base over time. In each case Claude requests the file operations and the developer's application runs them against its own storage.